The `tool_choice` argument of `client.messages.create` in the Python SDK for the Claude API forces a specific tool when its type is `tool` and its `name` matches a definition in `tools`. It works on models that accept forced tool use, such as Claude Opus 5 here. Claude Opus 5.6 and 5.5, Sonnet 5.6 and 5.5, Fable 5.2 and 5.1, and Mythos 5.2 and 5.1 return a 400 error.

```python
client = anthropic.Anthropic()

tools = [
    {
        "name": "get_weather",
        "description": "Get the current weather in a given location",
        "input_schema": {
            "type": "object",
            "properties": {
                "location": {
                    "type": "string",
                    "description": "The city and state, e.g. San Francisco, CA",
                }
            },
            "required": ["location"],
        },
    }
]

response = client.messages.create(
    model="claude-opus-5",
    max_tokens=1024,
    tools=tools,
    tool_choice={"type": "tool", "name": "get_weather"},
    messages=[{"role": "user", "content": "What's the weather like in San Francisco?"}],
)
```